Users of zsh, bash, fish and PowerShell can all get shell completion for Anthropic's `ant` CLI, which exposes Claude API resources as subcommands. The shell is named as the last argument, with `pwsh` standing for PowerShell. Quoting needs care: left unquoted, the word beginning with `@` is taken by PowerShell for a variable and discarded. The general form keeps the quotes:

```sh
ant '@completion' {zsh|bash|fish|pwsh}
```